"Can't we just tell our Anthropic contact that this organization has no patient data anymore?" asks a developer at a call-center quality-review vendor. The company holds two existing arrangements with Anthropic, one about health information and one about not retaining data, and it wants to bring Anthropic's safeguards program to its customers without creating anything new.

The answer is no. The two arrangements are a Business Associate Agreement (BAA) and Legacy Zero Data Retention (ZDR). A company that has both should use Enterprise Frontier Safeguards (EFS) in a new organization on Claude Platform.

It must not confirm that its current organization is free of protected health information (PHI). That holds for both routes: the Verification Portal and the account team. Confirming that an organization doesn't process PHI rules out HIPAA readiness for it, and that choice is hard or impossible to reverse.